Celigo's connector for Claude, by the company's own description in the Claude marketplace, lets users build and manage automations across their business applications using natural language commands. Celigo adds that this works "all without compromising on security or governance." Both the natural language capability and the security claim are stated by Celigo.